Noah's operations console lists everything that arrives in an agent session. A colleague has set up a prompt to fire on a schedule, and in the list those deliveries blend in with other task notifications. Noah wants to give them their own label.

In the Claude Agent SDK for TypeScript, `SDKMessageOrigin` describes where a message came from, and one of its members is `task-notification`. Version 0.3.214 added an optional `subkind: 'scheduled-trigger'` to that member, marking deliveries that are the fired prompt of a user-configured scheduled task. Noah's console can check the origin's `subkind` and show a "scheduled" label when it equals `'scheduled-trigger'`. The field is optional, and it can hold another value: version 0.3.224 added `'peer-send-message'` for notifications raised by a cross-session `SendMessage`.